**Our config stores `fallbacks` as comma-separated model IDs. Can I forward that string as is?**

No. The `fallbacks` field of server-side fallback accepts exactly one string, `"default"`. Any other string, a comma-separated one included, produces a 400 `invalid_request_error`:

```text
fallbacks: Input should be a valid array
```

Split the config value and build a list of entries, one per permitted fallback model and three at most:

```json
"fallbacks": [
  {"model": "<first permitted model ID>"},
  {"model": "<second permitted model ID>"}
]
```

The alternative is the literal `"default"`. The feature is in beta, so send the header `server-side-fallback-2026-07-01`. With `server-side-fallback-2026-06-01`, even `"default"` returns this error.